**Q: I manually changed a member's seat tier in Claude for Government even though a group mapping says otherwise. Will directory sync undo it?**

Usually, yes. Claude for Government release 2026.11.02.1 updated directory sync so that a seat tier or role that an admin sets against a group mapping usually returns to the mapped value sooner than before. A primary owner role is the exception. Free seats also matter: if the mapped seat tier has no free seat, the member stays on the tier that the admin set, and a member who is waiting for a seat can take the seat they left.